**BotDelegate.cpp in the Zoom plugin's Linux Video SDK example**

`BotDelegate.cpp` is the implementation file of the Linux session-join example that ships with the Zoom plugin in the anthropics/knowledge-work-plugins GitHub repository. It begins by including `BotDelegate.h` and then defines the callbacks of `BotDelegate`, a class derived from the Zoom Video SDK interface `IZoomVideoSDKDelegate`. Its callbacks cover session join and leave, errors, user events, session passwords, host, manager and name changes, and raw audio. Most of them log what happened with `printf`.

```cpp
#include "BotDelegate.h"

void BotDelegate::onSessionLeave() {
    printf("[EVENT] Session left\n");
    running_ = false;
}
```